Tomás, a freelance game developer, wants Claude Code to know about a friend's catalog of plugins. His first draft in `~/.claude/settings.json` is a plain list of repository names, and he wonders whether that is the right shape.

It isn't. The setting he needs, `extraKnownMarketplaces`, registers plugin marketplaces, and its value is an object rather than an array. Each key is a marketplace name. Each value is another object holding a `source` object, which says where the marketplace lives, and optionally an `autoUpdate` Boolean. The setting is unset by default, so Tomás adds the whole key himself.

```json
{
  "extraKnownMarketplaces": {
    "friend-tools": {
      "source": {
        "source": "github",
        "repo": "friend-studio/claude-plugins"
      },
      "autoUpdate": false
    }
  }
}
```

Here `friend-tools` is the marketplace name. `autoUpdate` sits beside `source`, not inside it, and he could leave it out.